**Troubleshooting: `AlreadyExists` while storing an MCP tunnel's connect token**

*Applies to:* a Claude Enterprise MCP tunnel being installed on Kubernetes.

*The step.* A connect token, which an Owner creates in claude.ai, is what a tunnel client connects with. These commands create a dedicated namespace and save the token in a Secret, reading it from a prompt:

```bash
kubectl create namespace mcp-tunnel
(
  printf 'Connect token: '; read -rs TOKEN; echo
  [ -n "$TOKEN" ] && printf %s "$TOKEN" |
    kubectl -n mcp-tunnel create secret generic tunnel-connect \
      --from-file=connect-token=/dev/stdin
)
```

Success is reported as `secret/tunnel-connect created`.

*Symptom.* `kubectl` returns `AlreadyExists` for the namespace.

*If a tunnel stack still runs there,* leave it alone. Reusing its name can replace the running stack, so pick another install name.

*If the namespace belonged to a removed install,* list its Secrets:

```bash
kubectl -n mcp-tunnel get secrets
```

The error can be ignored only when no Secret of that install predates this step. Leftovers matter because setup keeps any certificate authority (CA) it finds in the namespace. When one is listed, switch to another install name and repeat the token step. If your attempt created `tunnel-connect` in the old namespace, delete that Secret.

*Choosing the new name.* It must contain `mcp-tunnel`. Use it in every step and command for this install, including as the namespace. Other reasons to rename are wanting a different release name or, with Argo CD, finding that an Application or an earlier install's namespace already has the name, unless you are reusing your files after a compromise. When keeping an existing install, work in a new directory so its files survive.